**Which error a customer without funds produces**

Picture three customers whose organizations pay for your app's Claude API requests through Claude Platform OAuth linked billing (beta). One never set up billing and is refused with `403 user_profile_not_billable`. Another has billing set up but has no credit at the moment the request comes in, which yields `402 linked_organization_spend_limit_reached`. The third runs out while Claude is already replying, which is the usual cause of a midway `linked_organization_billing_unavailable`. That last code doesn't prove that credit ran out, since a suspension can also cut a reply.